A field sales trainer spends her week watching reps look up shop owners one at a time before they knock on doors. She asks whether larger companies ever worked this way. Cox Communications did before it rebuilt its sales process with Claude and Accenture. The June 29, 2026 Claude case study describes field sales as fairly manual: a seller heading to a street of small businesses would open Salesforce, research each prospect by hand, and assemble a prep sheet, sometimes printing it to carry to meetings. The case study calls the underlying data the real problem. Lead lists ran only about 13% accurate and were expensive to build, so sellers and marketers chased prospects that went nowhere.